**Q: Concrete examples of control-band monitoring with Claude?**

Anthropic's AI-native SDLC playbook lists three. In each, a deterministic script watches a metric against statistical bands, measured in standard deviations (σ) from a rolling baseline, and invokes the agent on a breach.

1. **CI test failure rate breaches 3σ.** The agent quarantines the flaky test or opens a revert PR, and the review gate decides.
2. **Post-deploy 5xx rate breaches 3σ with a deployment in the window.** The agent triggers the existing rollback pipeline.
3. **PR cycle time trips a drift rule.** The agent writes a report for engineering leadership.

The playbook notes that the third case shows the harness works for process metrics as well as production ones.